**Q: Claude Code edited a skill file in my synced account-skills folder, so I figured the change was now on my claude.ai account too. Also, `ListPlugins` shows everything I installed locally, right?**

Both assumptions are mistaken. An edit to a file in the synced account-skills folder, which holds skills synced from your claude.ai account, is not saved to that account. Claude Code 2.1.275 (September 17, 2026) improved the results of the Write and Edit tools for those files so that they state this and explain how to save the change.

As for `ListPlugins`, that release improved the tool's description so Claude knows what it covers: plugins enabled on your claude.ai account. Plugins that you installed locally with the `/plugin` command are not what it lists.